**A long-lived proposer/analyzer session**

In eval hill-climbing on a Claude-powered app, the proposer/analyzer reads traces and suggests the next change, and it may run as its own long-lived session. When it does, its working artifacts belong under the flow directory, where the loop keeps its files. Those artifacts are the traces and scores it was handed and its rationale for every change. Storing them lets an interrupted loop rebuild the proposer itself, which a record of scores alone cannot do.